**Matching key scopes to request methods in the Claude Tag API**

A key that can list Slack channels but fails when it tries to change or remove one may hold only the read scope. The beta Claude Tag API, available on a Claude Enterprise plan, ties scopes to HTTP methods: reading with `GET` takes `read:claude_tag`, while `POST` or `DELETE` takes `write:claude_tag`. Only the organization's primary owner can create the key. When the scope doesn't match the request, the error code is `api_key_scope_missing`, and the fix is to use a key with the needed scope.